# Code review: a Python summarizer for Compliance API Activity Feed entries

This function takes one parsed activity from the Compliance API Activity Feed and writes a sentence about it.

```python
def describe(activity):
    actor = activity["actor"]
    if actor.get("ip_address") == "0.0.0.0":
        return "Anthropic did this"
    if activity["type"] == "claude_file_viewed":
        return f'{actor["email_address"]} read {activity["filename"]}'
    if actor["type"] == "user_actor":
        return f'{actor["email_address"]} did this personally'
```

**First branch.** The address does not support that conclusion. On `platform_memory_store_created`, `platform_memory_created`, `platform_memory_updated` and `platform_memory_deleted`, `0.0.0.0` indicates that no client address was recorded. It leaves open whether the user or Anthropic acted, so report "no client address recorded" for those four types.

**Second branch, the verb.** `claude_file_viewed` is logged whenever a Claude app loads the file from Anthropic's servers, as are `claude_chat_viewed` and `claude_project_viewed` for chats and projects. Loads may happen in the background, repeats are not deduplicated, and an app can show a cached copy with no load at all. "Loaded by an app" is accurate; "read" is not.

**Second branch, the field.** `activity["filename"]` can raise `KeyError`. As of September 24, 2026, `filename` and `title` on file, project document and artifact activities are always `null`, an empty string or omitted, even on entries recorded earlier. Print `claude_file_id` instead. The branch also reads `email_address` before checking `actor["type"]`, which determines whether that field exists.

**Third branch.** Remove "personally". `user_actor`, carrying `email_address`, `user_id`, `ip_address` and `user_agent`, represents a signed-in claude.ai or Claude Console user, but work that Anthropic runs on that user's behalf can be reported the same way instead of as `system_actor`.